A DevOps lead finds that developers are steering the coding sessions on their laptops from their phones and starting sessions in the cloud, although nobody edited their role. On a Claude Enterprise plan, custom roles that already granted Claude Code have two related capabilities turned on so that users' access doesn't change. Claude Code cloud sessions lets members run sessions in the cloud. Claude Code remote control lets them control sessions running on their own computer from claude.ai/code or Claude Mobile.

To restrict either one, an admin turns it off under Claude Code on the role's Capabilities tab. Remote control requires cloud sessions, so when cloud sessions is off, users also can't use remote control or start fixes in Claude Security.